**Q: Reply on my message thread stopped before it finished. Do I send "please continue"?**

No extra message is needed. On a message thread (beta) in the Anthropic Python SDK, a reply can stop before it is complete when `resumption` is enabled along with the `resumption-2026-10-08` beta. To resume it, call `send()` with no messages:

```python
resumed = thread.send()
```

If the stop happened while `thread.tool_runner()` was running the tool loop, call `thread.tool_runner()` again instead. Check where your runner came from, though. A runner created with `client.beta.messages.tool_runner()` doesn't expose its thread, so it can't be resumed this way.